**What is Claude Opus 5.6 meant for, and do I have to redo my thinking and effort settings?**

*We run a coding agent on Claude Opus 5.5. Is 5.6 aimed at that kind of work, and will our request settings still be accepted?*

Your agent fits the intended use. Claude Opus 5.6, model ID `claude-opus-5-6`, is built for long-running agentic coding and knowledge work. It accepts the same thinking, effort, and tool choice settings as Claude Opus 5.5, so those three groups of settings remain valid after the switch.

Accepted settings do not make the upgrade a drop-in swap, though. Other areas, including data retention, edits to earlier turns, and schema keywords, have changes that can break code written for Claude Opus 5.5, so review those before you move traffic.